Cookies, API keys carried in headers and tokens in query strings can reach Anthropic from a Claude Code self-hosted environment (public beta, Team and Enterprise plans, off by default). Secrets like these, when sessions send them, may be part of two things that Anthropic receives in addition to the conversation: request checks and relayed GitHub traffic. Both come from the self-hosted Agent Proxy, the public beta component that needs Claude Tag, when sessions are routed through it.